A tile manufacturer's developer sent one label, the factory name, to a Claude project and got five labels back in the response. The credential had been set up for writing only, so the extra data looked like a bug.

It is expected behavior for project tags in the Admin API (beta, header `ce-project-tags-2026-10-09`). Project tags are key-and-value labels on a project, and the request that changes them is:

```
POST https://api.anthropic.com/v1/organizations/apps/projects/{claude_project_id}/tags
```

Each request that sets or removes tags returns all of the project's tags. An Admin API key with only the `write:project_tags` scope therefore still sees them. The developer can print the response to show the project's full set of labels after a change, and shouldn't assume that the write scope keeps those labels out of the key's view.